A radio station archives its broadcasts with an agent that tags recordings, and a Bash script starts one Docker container per session. The script's author printed the variables that the poller set, found IDs and the environment key, and saw no session credential to hand on.

With Claude Managed Agents self-hosted sandboxes (beta, header `managed-agents-2026-04-01`), `ant beta:worker poll --on-work ./spawn.sh` delivers the claimed work item as JSON on the script's standard input. Its `secret` field holds the credential that Anthropic issues for that session. The script extracts it with `jq`, which the poller host must have, and passes it as `ANTHROPIC_WORK_SECRET` only into the sandbox serving that session:

```bash
#!/bin/bash
ANTHROPIC_WORK_SECRET="$(jq -r '.secret // empty')"
export ANTHROPIC_WORK_SECRET
exec docker run --rm \
  -e ANTHROPIC_SESSION_ID -e ANTHROPIC_WORK_ID \
  -e ANTHROPIC_ENVIRONMENT_ID -e ANTHROPIC_BASE_URL \
  -e ANTHROPIC_WORK_SECRET \
  your-image
```

The environment key stays on the host, and the secret is never logged.